Each daily entry from Get Activity Summaries (`GET /v1/organizations/analytics/summaries`), a beta Claude API endpoint for Claude Enterprise organizations with a `read:analytics` key, includes the timestamps `starting_at` and `ending_at`. It carries `assigned_seat_count` and `pending_invite_count`, the active user counts `daily_active_user_count`, `weekly_active_user_count` and `monthly_active_user_count`, and the rates `daily_adoption_rate`, `weekly_adoption_rate` and `monthly_adoption_rate`. Seat, invite and adoption fields are null when the request is filtered by `rbac_group_id`.